**Q: Can Claude operate a desktop application for me? And is an API key all I need to try it?**

Computer use is the feature for this: it lets Claude operate a desktop app through your program. An API key alone isn't enough to try it, though.

The Claude Academy course "Tool use with the Messages API" teaches computer use, and trying it yourself takes three things. You need an API key from a Claude Console account, as with every technique in the course. You also need a desktop running in a container, plus your own code to drive that desktop. Following the lesson requires no such setup, because you write no code on the course page.